# Choosing where to act on a Claude plugin

A Claude plugin packages skills, MCP connectors, and commands and agents so they can be added to Claude as one unit. The right next step after learning about plugins depends on your role and on where you work.

**If you use a plugin in chat, Cowork, the Claude desktop app, or Claude Code,** confirm that the components you care about work on that platform. Support is documented component by component for each of those four places, and it is not uniform. Agents and hooks show the difference: chat skips them, except in a conversation with the unified Claude experience, which combines chat and Cowork. They can run commands on your computer when Claude Code runs there, and in Cowork sessions on your computer.

**If you run an organization on a Team or Enterprise plan,** you can manage plugins for members instead of leaving each person to find them. An organization has three choices for a plugin: make it available, have it installed by default, or make it required. An Owner also controls which plugin sources members see and whether they can add their own.

**If you work in a terminal,** Claude Code lets you install and manage plugins from the command line.

**If you prefer the apps,** adding a plugin to your account starts from the plugins page at claude.ai/customize/plugins. In the desktop app, select **Plugins** in the sidebar, or **Customize** and then **Plugins** if the sidebar shows **Customize**.

An administrator rolling out a plugin usually needs two of these branches. Before marking a plugin as installed by default or required, check which of its components work in the apps that members actually use.